A tabletop game publisher has a 200-page rulebook and several hundred player questions to answer for a printed FAQ. Nothing is urgent, and every request needs the same rulebook.

Two Claude features combine here: the Message Batches API, which runs requests asynchronously at 50% of standard prices, and prompt caching, which marks shared content for reuse. In Python, one `system` list is defined once, with `cache_control` on the large text block, and every request receives that same list. Only the user question changes.

```python
shared_system = [
    {"type": "text", "text": "You are a rules expert."},
    {"type": "text", "text": rulebook_text,
     "cache_control": {"type": "ephemeral"}}
]

message_batch = client.messages.batches.create(requests=[
    Request(
        custom_id=f"faq-{i}",
        params=MessageCreateParamsNonStreaming(
            model="claude-opus-5-6",
            max_tokens=16000,
            system=shared_system,
            messages=[{"role": "user", "content": question}]
        )
    )
    for i, question in enumerate(questions)
])
```